Enabling `eager_input_streaming` on a tool activates fine-grained streaming of that tool's parameter values in the Claude Messages API. The setting works per tool, so each individual tool that should use fine-grained streaming needs it enabled. For comparison, the API's default behavior is to buffer each key and value of a tool call's `input` until it is complete, which can leave delays between streaming events while the model generates a value.